**Can the thinking budget equal `max_tokens`?**

*Stuck on a Claude model from before the 4.6 releases. I set both numbers to 1024 to keep things small. Is that allowed?*

No. Models older than Claude Opus 4.6 and Claude Sonnet 4.6 use budget-based extended thinking in the Messages API, and two rules apply to `budget_tokens`: it must be at least 1024, and it must be less than `max_tokens`. Your value meets the minimum but is not smaller than `max_tokens`, so raise the latter:

```json
"max_tokens": 16000,
"thinking": {"type": "enabled", "budget_tokens": 1024}
```

The budget goes together with `"type": "enabled"`. Do not carry this shape to newer models: Opus 4.7+, Sonnet 5+ and Fable or Mythos 5/5.1/5.2 return a 400 for `budget_tokens`.